**Will a token count reflect the summary I'm about to request?**

No. A developer who adds `compaction` to a counting request, hoping it changes the result, finds the parameter disregarded. Its only effect there is an error: a 400 comes back if the request sets `compaction` and its `messages` hold an async tool's `tool_result` block with `status: "running"`. The parameter belongs to on-demand compaction, a beta feature of the Messages API, and this is how Claude's token counting endpoint treats it.